Anyone looking for a switch that blocks Anthropic staff from viewing content should not expect one from the human-access audit record. That record reports views; it does not approve or deny them. Turning it on also gives Anthropic no additional permissions. The scope of possible access stays the same with or without it, and the only change is that human views of covered content become visible as events in the Compliance API Activity Feed. The feature that behaves this way is Access Transparency.